**Q: Slash command to run one test file and get fix suggestions?**

The plugin-dev command-development skill for Claude Code has a "Testing Pattern" for this job:

```markdown
---
description: Run tests for specific file
argument-hint: [test-file]
allowed-tools: Bash(npm:*)
---

Run tests: !`npm test $1`

Analyze results and suggest fixes for failures.
```

`argument-hint: [test-file]` documents the expected argument for autocomplete, and `$1` is replaced by the first argument you type. `allowed-tools: Bash(npm:*)` scopes bash to npm commands. The `!` line runs `npm test` on that file inline, before Claude processes the command. The last line then directs Claude to analyze the results and suggest fixes for failures.